**Deciding where a Bedrock agent's tools execute**

A Claude Managed Agents session on Amazon Bedrock, a beta offering, can run its built-in tools either inside your AWS account or on your own machine, and you pick one each time you create a session. For your AWS account, supply the ARN (Amazon Resource Name) of your AgentCore Runtime or an endpoint of it. For your own machine, supply your Bedrock project's self-hosted environment ARN. No environments API exists on this platform. The chosen ARN goes in the session's `environment_id`, which Java calls `environmentId`, PHP calls `environmentID`, and Go and C# call `EnvironmentID`.